Authors using an ebook-formatting assistant chat about fonts and chapter headings for a long time before anyone asks for the slow full-book conversion. To keep early requests lean, the developer plans to extend the tool list only at that moment.

For the wait tool, that plan has a cost. This tool, part of async tools on the Claude Messages API, lets Claude pause until a slow result arrives. Introducing it mid-conversation changes `tools`, which invalidates the prompt cache and can affect earlier thinking blocks.

The entry belongs in the conversation's first request, and in every later request that sends `tools`:

```json
{ "type": "wait_20261101", "name": "wait", "max_wait_seconds": 600 }
```

Declaring it early means that the application must handle `wait` calls from the start, because Claude can make one with nothing running. Async tools work on Claude Opus 4.8 and newer models without a beta header.